A byte order mark invalidates a Safety Case response file, the JSON in which your team reports its findings in Enterprise Frontier Safeguards (beta). Anthropic treats a file with that mark as no response at all. Windows PowerShell 5.1 adds one, so check any file produced with it. Four further requirements apply: the content is plain JSON, its size is at most 256 kB, no key appears twice, and the object uses your bucket's default encryption.